An office administrator uses Claude for a dozen small jobs: meeting summaries, room booking notices, reminders to staff. The outputs vary in length and layout, and he wants one habit he can apply everywhere instead of a different trick for each task.

That habit is writing quality guidelines, a short list of the qualities the output should have, such as its length, structure and required content. Quality guidelines work well for almost any prompt written for Claude, and they are the baseline for consistent, useful output. For a meeting summary he might add:

```
Guidelines:
1. Keep under 150 words
2. List decisions before action items
3. Name an owner for each action item
```

He can write a similar list for the notices and reminders. Process steps, which tell Claude how to work through a problem, are the other approach, and they are particularly valuable for troubleshooting and decisions.